A retail chain's administrator, Lucía, wrote a separate message for the warehouse team in the Admin Console for Claude Desktop on 3P (third-party mode). It appeared as a dialog covering the whole window, although she had never chosen that.

The cause is inheritance in `organizationAnnouncement` (since version 5.1231.0), the key that shows people one closable message. A group's message keeps the organization's `id` and `placement` unless the group sets its own. The chain's organization-level message used `modal`, so the warehouse group got the dialog too.

To get the card on the start screens of Claude and Code, Lucía sets `placement` to `inline` in the group. The inherited `id` matters as well: with an `id`, people who closed the message see it again only when that `id` changes. Giving the group its own `id` lets her decide when the warehouse message reappears.